A `ProcessingStatus` of `"canceling"` is what a Go developer sees on a Claude Message Batch (an asynchronous group of Messages API requests) in the response to a cancel request. The cancel call hands back the batch itself together with an error value, so the code checks the error first and then reads the status from the returned object.

```go
b, err := client.Messages.Batches.Cancel(ctx, batch.ID, anthropic.MessageBatchCancelParams{})
if err != nil {
    log.Fatal(err)
}
fmt.Println(b.ProcessingStatus) // "canceling"
```

The Go SDK method producing this pair of values is `client.Messages.Batches.Cancel`.